**Intake of Data Subject Requests in the Compliance-Check Skill**

A data subject is the person whose personal data an organization processes, and a data subject request is that person's request concerning the data. The compliance-check skill in Anthropic's Legal Productivity Plugin, kept at `legal/skills/compliance-check/SKILL.md` in the anthropics/knowledge-work-plugins GitHub repository, divides the intake of such a request into four steps.

The first step is classification. The skill recognizes eight request types: access, meaning a copy of personal data; rectification, meaning correction of inaccurate data; erasure or deletion, also called the "right to be forgotten"; restriction of processing; data portability in a structured, machine-readable format; objection to processing; opt-out of sale/sharing under CCPA/CPRA; and limiting the use of sensitive personal information under CPRA.

Next comes the question of which regulation or regulations apply. Three questions settle it: where the data subject is located, which laws apply given the organization's presence and activities, and what the specific requirements and timelines are.

Identity verification is the third step. The team confirms that the requester is who they claim to be, using reasonable measures proportionate to the sensitivity of the data. The skill says not to require excessive documentation.

Logging closes the intake. The entry holds six fields: date received, request type, requester identity, applicable regulation, response deadline and assigned handler. The earlier steps supply the type, the regulation and the identity.

The skill assists with legal workflows but does not provide legal advice, and it says that qualified legal professionals should review compliance assessments.